**Our pipeline runs Helm once per upgrade. Does that work with server autoscaling?**

*We stop the servers, upgrade, and run one Helm step. This is self-hosted Claude Managed Agents on Kubernetes, and we just enabled autoscaling.*

One step is no longer enough. When autoscaled servers have been stopped for an upgrade, rollback or restore, the server's usual `helm upgrade` leaves them at zero replicas. Split the pipeline into two consecutive runs. Add these options to the first:

```bash
--set server.autoscaling.enabled=false --set server.replicas=2
```

If that run fails, the retry must carry the same options. Have the pipeline wait until the servers are ready, then run the command a second time without them, which turns autoscaling back on. The server count briefly falls to one during that second run.